**Scope and precedence of `tlsTerminate`**

`sandbox.network.tlsTerminate`, the experimental Claude Code setting that has the sandbox proxy terminate TLS, is scoped to user or managed settings. User settings are `~/.claude/settings.json`, and managed settings are what your organization deploys. A repository cannot enable the feature or provide a certificate authority for it. If several honored sources set the key, Claude Code takes the value from the highest-ranked one. Managed settings rank first, the `--settings` flag second, and user settings third.